**Q: A teammate told me that in Anthropic's Terraform provider, the agent toolset's default configuration always wins, so turning off one tool individually does nothing. True?**

Your teammate has the precedence backwards. In the `anthropic_beta_agent` resource, which defines a Claude Managed Agents agent, `tools.agent_toolset_20260401` has a `default_config` applied to all tools in the set and a `configs` list of per-tool overrides. An entry in that list, such as `glob`, `grep`, `read` or `web_fetch`, takes an optional Boolean named `enabled`. It sets whether that tool is enabled and available to Claude, and it overrides the `default_config` setting.

This example turns off `web_fetch` regardless of the toolset default:

```terraform
tools = [{
  agent_toolset_20260401 = {
    configs = [{ web_fetch = { enabled = false } }]
  }
}]
```